**When a public link isn't available for one artifact**

Dev, a hobby sailor on Claude Max, built a trip planner that fetches information from another website. He has shared other creations by link with no trouble, but he can't do so with this one. A second creation, where he has just uploaded a file, is blocked as well.

Two kinds of Claude artifacts can't use "Anyone with the link." The first is artifacts that connect to other websites, which describes the trip planner. The second is artifacts with an uploaded file that is still being checked or that didn't pass the check.

For the second artifact, the block may just mean the check hasn't finished, while a file that failed the check keeps link sharing unavailable. Email invitations (beta) aren't a way around it, since the same two kinds of artifacts can't be shared by invitation either.